# Decision guide: an EFS control is missing from the Claude Console

Platforms that offer Enterprise Frontier Safeguards (EFS) to their customers sometimes can't find a control in the Claude Console. The right response depends on whether the task belongs in the API, an earlier step was skipped, or a role or access requirement isn't met.

## Switch to the API

- **You want to download the eligibility list**, the list that customers are matched against. The Console offers no such download, so use the API. If the API isn't an option for you, your Anthropic account team can send the list and each later version as a CSV file with the version's ID.
- **Eligibility list version isn't shown.** The Console then can't record a list match. Mark a customer you found on the list through the API.
- **Add user profile isn't shown.** Create the customer's user profile with the API.

## Complete an earlier step

- **The version you matched against is absent under Eligibility list version.** Match the customer against the newest eligibility list first.
- **Use this workspace exclusively for one of your customers is absent.** This checkbox needs at least one user profile, so create the customer's profile. Ask your account team if it still doesn't appear.

## Check your role, access, and page settings

- **Configure, on the Programs page:** check your access to EFS.
- **EFS eligible:** confirm that you hold the Organization Admin role and that your organization accepted the EFS terms. When both hold, ask your account team.
- **Encryption keys:** confirm the Organization Admin role, and confirm that **Organization** is selected on the **Data retention** page. If a day has passed since you got access to EFS and the control is still missing, ask your account team or contact support.